The meetings that an O365 MCP connector returns during a Cowork request are sent to a Claude Enterprise organization's AI security server before the flow continues, while the finished schedule that Claude writes back to the application is not sent, since responses aren't hooked today. Earlier in the same flow, the user's prompt also waits for a verdict, and so does Claude's "Check calendar" tool call, though only with **Validate tool calls** on. These three checkpoints are the ones that Inference hooks provide.